**Reorganizing project folders and updating a tracker list**

A parks project coordinator wants Claude Desktop to rename site-survey files in SharePoint, hand a colleague a link to them, and add rows to the team's SharePoint task list.

In Claude for Government, two write permissions of the Microsoft 365 connector apply. `Files.ReadWrite.All` lets Claude create, replace, rename, move, copy and delete files and folders the member can edit in OneDrive and SharePoint, create sharing links for people in the agency's Microsoft tenant, and publish pages on SharePoint sites. `Sites.ReadWrite.All` lets it add, edit and delete SharePoint list items.

An administrator selects both under **Access** on the Config page's **Microsoft 365** card and approves them on the Entra app registration. The link also needs **Sharing links** under **Optional tools**, while list edits and page publishing need **SharePoint lists and page publishing**. Both tools are off by default and need Claude Desktop 19.9903.0 or later.